The matter-workspace skill belongs to privacy-legal, the Privacy Counsel Plugin in Anthropic's claude-for-legal GitHub repository. It manages matter workspaces, each of which keeps one client or engagement's context separate from every other. Its intended users are multi-client practitioners in private practice, whether solo, at a small firm or at a large firm. The skill describes itself as "the thin file-management layer" that makes sure context from one matter does not leak into another, and it is invoked as `/privacy-legal:matter-workspace`.